`allowUnixSockets`, `allowAllUnixSockets`, `allowLocalBinding`, and `allowMachLookup` are sub-keys of `sandbox.network` in Claude Code, and they share the same scope. Each can go in any settings file: user (`~/.claude/settings.json`), project (`.claude/settings.json`), local (`.claude/settings.local.json`), or managed settings from an organization. Limits apply when they appear in project and local settings.